An older deck or design in Claude still shows the earlier brand values after its design system changes, because each one carries a copy taken when it was created. Bringing it up to date means asking Claude to update it. The design system itself, if it was built from a code repository, is refreshed by editing the code and then repeating the sync from GitHub. Your notes and page edits survive that repeat sync. This is part of the design systems beta available on Pro, Max, Ultra, Team and Enterprise, but not Free.